**Is there something in the Claude marketplace that stops Cowork from starting blank every time I open a new session?**

Yes, the Cowork Memory plugin is listed in the Claude marketplace for that purpose. It provides persistent memory across Cowork sessions, meaning that context from one session carries over into later ones. According to the plugin's listing, it automatically recalls four kinds of things: past decisions, file changes, insights and errors. The listing gives the aim as making sure that you "never lose context between sessions." That wording is the listing's own claim about what Cowork Memory does.